**Who in a Claude Console organization is allowed to generate one of those `sk-ant-admin...` keys?**

Only members with the `admin` organization role. That prefix marks a Console Admin API key, one of the credentials the Admin API accepts for managing members, workspaces, invites, and API keys programmatically.

Claude Console organizations have five roles: `user`, `claude_code_user`, `developer`, `billing`, and `admin`. The first four can't create this key. An individual Console account can't create one either until it sets up an organization on the Organization settings page (`platform.claude.com/settings/organization`). Once an admin has provisioned the key, it is sent in the `x-api-key` header or the `authorization: Bearer` header.